**ICP MCP tool list?**

ICP MCP, the Internet Computer (ICP) integration for Claude, provides 12 tools according to its Claude marketplace listing. Five have "canister" in the name: `canister_query`, `canister_update_call`, `get_canister_api_doc`, `get_canister_candid` and `get_canister_oql_schema`. Three begin with `icp_`, namely `icp_deploy`, `icp_deploy_upload` and `icp_oql_guide`. Another three refer to apps: `get_app_principal`, `list_app_accounts` and `open_app`. The twelfth is `candid_syntax_guide`. The listing describes the integration as a whole as a way to discover apps and their services, query app data, make authorized updates, and create and deploy new ICP apps from a conversation with Claude.